# Code review: token budget and cleanup in a Kotlin MCP client

A teammate's draft Kotlin chatbot uses the Anthropic Java SDK to call Claude and the Model Context Protocol (MCP) Kotlin SDK to reach a local tool server. The review approved one part and requested two changes.

**Approved: the connection.** The draft launches the server as a child process and communicates over its standard input and output (stdio). Here `command` is the list holding the launcher and the script path:

```kotlin
val process = ProcessBuilder(command).start()
serverProcess = process
val transport = StdioClientTransport(
    input = process.inputStream.asSource().buffered(),
    output = process.outputStream.asSink().buffered(),
)
mcp.connect(transport)
```

**Change 1: raise the token limit.** The draft sized `max_tokens` for the visible answer alone. However, `claude-haiku-5-5` thinks adaptively unless told otherwise, and the limit covers thinking and reply together. A value of 10,000 leaves space for both.

**Change 2: release resources.** The draft never shut anything down. Implementing `AutoCloseable` gives the class one place to close the MCP client (inside `runBlocking`), destroy the server process if one was started, and close the Anthropic client.

The revised skeleton:

```kotlin
private const val MODEL = "claude-haiku-5-5"
private const val MAX_TOKENS = 10_000L
private const val MAX_TOOL_TURNS = 10

class MCPClient(apiKey: String) : AutoCloseable {
    private val anthropic = AnthropicOkHttpClient.builder()
        .apiKey(apiKey)
        .build()
    private val mcp: Client = Client(
        clientInfo = Implementation(name = "mcp-client-cli", version = "1.0.0")
    )
    private var serverProcess: Process? = null

    override fun close() {
        runBlocking {
            mcp.close()
        }
        serverProcess?.destroy()
        anthropic.close()
    }
}
```

The constructor's `apiKey` goes to `AnthropicOkHttpClient.builder()`, the MCP client is named `mcp-client-cli`, and `MAX_TOOL_TURNS` limits the tool-calling loop to ten rounds.